Gabriel, a freelance web developer, likes seeing a price estimate whenever he changes models, but he doesn't want his own script to block him or add a question. A short notice is enough.

In Claude Code v2.1.251 or later, a `PreModelSwitch` hook can simply report. It runs before the requested switch, and Claude Code shows the user any `systemMessage` the hook returns, no matter what the decision is. A cost-report hook only needs to print JSON with that field and exit 0:

```json
{"systemMessage": "Estimated cache write for this switch: $1.14"}
```

Gabriel fills in the amount from `estimated_cache_write_usd` in the hook input, which estimates the US dollar cost of writing the conversation's tokens to the new model's prompt cache. The same `systemMessage` would also be displayed if a hook's decision were `"deny"` or `"ask"`.